A sales operations analyst has rewritten his meeting-prep assistant's instructions five times, yet its company summaries stay polished and empty of recent numbers. Better wording will not fix this, because a Claude Agent SDK agent with a good system prompt and no tools cannot look anything up. Stage 0 of the guided demo in Anthropic's agent-sdk-workshop repository (Python) shows the symptom deliberately. Running `claude-sonnet-4-6` with every switch in `config.py` off, the agent writes a briefing that is articulate and well structured but probably wrong, vague, or hedged with phrases like "as of my training data". Asked "what was their Q4 revenue specifically?", it has no way to answer with confidence. It knows how to write a briefing and has nothing recent to put in it. The analyst's next step in the demo is `ENABLE_TOOLS = True`, which gives the agent research tools.